"What does the dot mean in this string?" asks a reviewer reading a pull request for a pet adoption matching app. The Go code under review passes `option.WithJSONSet("data.last_name", "Doe")` to a call made through the Anthropic Go SDK, and the reviewer expected a plain key name.

The first argument of `option.WithJSONSet(path, value)` is a path written in sjson syntax, the notation of the `github.com/tidwall/sjson` library for addressing a location in a JSON document. A dot steps into a nested object. So `"data.last_name"` points to the `last_name` field inside the body's `data` object, and the option produces this shape there:

```json
{"data": {"last_name": "Doe"}}
```

The names `data` and `last_name` are illustrative. The option serves for sending undocumented fields in a JSON request body, and the path syntax lets it reach fields below the top level.